**Can turn 3 of a Claude message thread stream, with a bigger `max_tokens`, when turns 1 and 2 didn't?**

Yes to both. Message threads, the beta Claude API feature enabled with the `message-threads-2026-08-12` header, treat `max_tokens`, `stop_sequences`, `stream`, `metadata` and `service_tier` as free fields, which can change from one turn to the next. Other fields that the message threads documentation doesn't name are free as well. The restrictions apply to two other groups. `system` and `tools` go on the create request only. Fixed fields, such as `model`, `thinking`, `tool_choice` and the set of beta headers, must keep their create-request values on every turn, or the API returns a 400 error with the code `thread_fingerprint_mismatch`.